A separate intent classifier routes the initial customer query in a Claude support chatbot. It is worth considering when the chatbot handles incredibly varied tasks. Adding one involves creating a decision tree: queries pass through the classifier and then continue to specialized conversations. Each of those conversations is configured with its own set of tools and system prompts.